**Artifact endpoints (Compliance API)**

Get artifact metadata and Download artifact content are endpoints in Anthropic's Compliance API that address an artifact by version, using `artifact_version_id`:

```
GET /v1/compliance/apps/artifacts/{artifact_version_id}
GET /v1/compliance/apps/artifacts/{artifact_version_id}/content
```

The first returns metadata for that artifact version and leaves out the content body. The second downloads the content of the version for compliance purposes.